**A truncation note on a saved tool result in Claude Code**

When the in-conversation preview of a tool result says that the saved file was truncated, the file on disk does not hold the full output. Claude Code began reporting this on September 8, 2026, with version 2.1.265, alongside a new size limit. That limit is 1 GB, and it is the cap on tool results saved to disk.